**How to Prepare a Finance Document Under the Acme Sample Guidelines**

These steps follow REFERENCE.md, the sample brand reference for the fictional Acme Corporation in the applying-brand-guidelines custom skill of Anthropic's claude-cookbooks repository.

1. **Pick the matching template.** A report takes the header, which places the logo, the title and the page count on one line. A slide deck takes the footer, with copyright, "Confidential" and page number. The third template, an email signature, lists name, title, company and tagline, phone, email and website.

```
[Logo]     [Document Title]     Page [X] of [Y]
```

```
© 2025 Acme Corporation | Confidential | Page [X]
```

2. **Set text at or above the minimum sizes.** Body text needs at least 11pt in print or 14px on screen. Captions need at least 9pt in print or 12px on screen.

3. **Apply the Finance rules.** Numbers in tables are always right-aligned, negative values go in parentheses, as in ($1,234), and data source citations are included. A Legal document would follow a different set at this step: numbered sections (1.0, 1.1, 1.2), document control information, and a "Confidential" watermark when one is needed.

4. **Name the file.** The standard format joins a date, document type, version and status with underscores:

```
YYYY-MM-DD_DocumentType_Version_Status.ext
```

The reference's example names show how the pattern is filled in. A first-version budget spreadsheet still in draft is `2025-01-15_BudgetAnalysis_v1_DRAFT.xlsx`, and a finished quarterly deck is `2025-01-15_QuarterlyReport_v2_FINAL.pptx`. The third status value that appears, APPROVED, is used in `2025-01-15_Proposal_v3_APPROVED.pdf`.